**Fixing a thread mismatch on a Claude fallback retry**

A refused request that continues a message thread can't be retried on another model, because each thread is tied to a single model. The error is `thread_fingerprint_mismatch`. It appears since the Claude SDKs' beta client-side refusal fallback middleware swaps `model` while leaving `thread` in place. The fix is to omit `thread`. Tool runner users need to disable the runner's thread, which is on by default.